Halfway through a long refactor that she supervises from her phone, a backend developer has authorized Slack again on claude.ai. She doesn't want to begin a fresh Claude Code session just to pick up the renewed connection.

She can keep the running one. After a claude.ai connector has been authorized, `/mcp reconnect` followed by the connector's name, with no quotes, reconnects it in a session that is already running:

```text
/mcp reconnect claude.ai Slack
```

The command works at the Claude Code prompt. It also works over Remote Control, which links the Claude mobile app and claude.ai/code to a session on your machine, on the condition that the session runs in an interactive terminal. From the mobile app or the web, the reply is `Reconnected "claude.ai Slack".` In the terminal, Claude Code says it reconnected to `claude.ai Slack`.